**Q: I assumed Community connectors in Claude run with restricted tools, since Anthropic hasn't fully reviewed them. So they can't do much harm, correct?**

That assumption is mistaken. After you connect a Community connector in Claude, its tools have the same capabilities and access as those of any other connector you grant. The Community label tells you about the review level (a third-party developer built it, and Anthropic screened it without reviewing it in depth). It doesn't limit the tools.

Labels do affect some things, such as how a connector is displayed in the Connectors Directory and whether an MCP App's embedded websites and entry points are available. Because the tools themselves aren't held back, connect only to developers you trust.